**Why an archived agent is missing from the list**

An agent that has been archived does not show up in a plain call to `GET /v1/agents`, the List Agents endpoint in the Managed Agents beta of the Claude API. Archived agents are excluded unless the caller asks for them. The switch is the boolean query parameter `include_archived`, which is optional, starts out false, and has to be true for archived agents to be returned.

```http
GET /v1/agents?include_archived=true
```